**Q: Does the Claude Compliance API tell me a file's Microsoft Purview label? And can I treat that as the file's definitive classification?**

It reports labels, but not as proof. The Get file metadata endpoint (`GET /v1/compliance/apps/chats/files/{claude_file_id}`) returns `purview_sensitivity_labels`, which holds the Microsoft Purview sensitivity labels that the file had when it was uploaded. The value is one of Found, NotApplicable, Unreadable, NotChecked or null.

The values come from unsigned text inside the file. That makes them a signal to alert on, not proof of how the file is classified. They also describe the file as of upload time. Null means that no answer is available, and the field is always null for a project file.